**Q: Our CISO wants the security team alone to own AI governance, and says that's what Anthropic's Zero Trust guide asks of larger companies. Is that accurate?**

A: It isn't. At the Enterprise tier, which most organizations with significant deployments should target, Anthropic's "Zero Trust for AI agents" guide calls for a formal governance framework with stakeholder oversight. That starts with a cross-functional AI governance committee including security, legal, compliance and business stakeholders, so security is one of four groups represented. The tier also asks organizations to implement approval processes for new agent deployments, create risk assessment procedures specific to agentic systems, and conduct regular policy reviews.